**Fable and Mythos models: web search or not? And any platform catches?**

Seven models across those two names support Claude's web search tool. The Fable ones are `claude-fable-5-2`, `claude-fable-5-1` and `claude-fable-5`. The Mythos ones are `claude-mythos-5-2`, `claude-mythos-5-1`, `claude-mythos-5` and `claude-mythos-preview`.

The catch concerns Claude Mythos Preview, which has its own platform list. For that model, web search is supported on the Claude API, Claude Models on Google Cloud (Google managed) and Microsoft Foundry. That is three of the five platforms where the tool is stable. The remaining two, Claude Platform on AWS and Claude Models on Google Cloud (Anthropic managed), are not on the Claude Mythos Preview list.